**Preparing a Python application to trace Claude calls**

Suppose a Python application calls Claude and you want a span for each request. If it has no OpenTelemetry SDK so far, two pip commands prepare it:

```bash
pip install --upgrade anthropic
pip install opentelemetry-sdk
```

The first brings the Anthropic Python SDK to its latest version. The second adds `opentelemetry-sdk`, with the console exporter used to print spans, and it can be skipped when the application already uses the OpenTelemetry SDK.